The **Code** tab of the Claude Desktop app can use Microsoft Foundry, but the app itself has to be configured for it. Who does the configuring depends on who installed the app. If your organization installed Claude Desktop, ask your administrator to configure it for Microsoft Foundry. If you installed the app yourself, follow the single-machine setup steps and enter the connection and model values for Microsoft Foundry.